Owen, a technical writer, uses Claude Code in the desktop app and never opens a terminal session. A colleague changed a plugin's files on his machine, and Owen assumes that he must abandon his current session to get the new version.

With Claude Code v2.1.260 or later he can stay where he is. The `/reload-plugins` command, which applies pending plugin changes without a restart, also runs in sessions that have no interactive terminal. These include the desktop app, the Agent SDK, and non-interactive mode with `-p`. Owen types `/reload-plugins` into the desktop app's prompt box himself, since the command runs in these sessions only when typed in directly.

One limit applies there: the reload does not connect or disconnect plugin MCP servers. If the change added or removed one, Owen gets that part in his next session.